**Q: We're on an Enterprise trial, and I keep bumping into my usage limit. Am I right that I can ask my admin for more from inside Claude Code?**

That's right, from Claude Code 2.1.248 onward. The command is `/usage-credits`, and it lets members of an organization request a higher usage limit from their admin. Version 2.1.248 added it for three kinds of Enterprise organization: those billed through AWS Marketplace, those on self-serve Enterprise, and those on Enterprise trials. Your trial falls in the third group. Keep in mind that what you send is a request addressed to the admin of your organization.